One second is the fallback wait after a rate-limited Zoom API call in the Zoom plugin's sample code; when the HTTP 429 response includes a `retry-after` header, that number of seconds is used instead.

```javascript
const retryAfter = error.response.headers['retry-after'] || 1;
await new Promise(r => setTimeout(r, retryAfter * 1000));
```

An expired token, signalled by HTTP 401, is met with a call to `refreshAccessToken()` and another try under the condition `attempt < maxRetries`, so a 401 on the final attempt is thrown rather than retried. Both branches belong to `getMeetingWithRetry`, in the partner-built plugin's guide "Meeting Details with Event Subscription".